A QA tester files two bugs against a Windows fitness-class app built on Zoom. People who join late never appear, and someone who turns a camera off and on again stays blank. The developer subscribed to video once at startup and expected the SDK to handle the rest.

The `video-sdk/windows` skill in the partner-built Zoom plugin (anthropics/knowledge-work-plugins) marks it as critical that video subscription in the Zoom Video SDK for Windows be event-driven and manual. The application subscribes and unsubscribes itself, in four delegate callbacks:

1. `onSessionJoin` is where it subscribes to self video.
2. `onUserJoin` is where it subscribes to new remote users.
3. `onUserVideoStatusChanged` is where it re-subscribes when video turns on or off.
4. `onUserLeave` is where it unsubscribes and cleans up.

The second callback covers late arrivals, and the third covers the camera toggle, so the developer should add subscription code to both.